**Two Claude Academy tutorials: model choice and financial services**

"Choosing a Claude model for knowledge workers" is a 7-minute tutorial on Claude Academy. "Claude for financial services overview" is another tutorial there, and it lasts 4 minutes. The titles name their subjects: selecting a Claude model for knowledge work in the first case, and Claude for financial services in the second. Both are listed under "Learn more" on the Claude product page.